To try out a rule that rejects malformed tool calls, Owen, a QA engineer at a travel site, starts a full agent session and watches what happens. He would prefer to call the rule straight from a terminal. The MCP Interceptors Working Group has this need on its list. Interceptors are a planned MCP primitive made up of validators, which give pass/fail decisions, and mutators, which transform context payloads. The group's charter of 2026-04-21 names CLI tooling for interceptor invocation and testing as one of its success criteria. The matching work item, a CLI client for interceptor invocation and testing, was listed as Ideating with no target date. Owen therefore has a goal to track, not a tool to adopt; the group's experimental extension repository is modelcontextprotocol/experimental-ext-interceptors.